**Handling status 400 when updating a Claude Tag Bundle's Plugins**

A client that receives a 400 from `POST /v1/organizations/claude_tag/bundles/{bundle_id}/plugins` can check `error.details.error_code` for one of six values. Two begin with `plugin_`: `plugin_not_available` and `plugin_limit_exceeded`. Two begin with `bundle_`: `bundle_on_call` and `bundle_attachment_not_supported`. The remaining pair begins with `cmek_`: `cmek_operation_unsupported` and `cmek_not_ruled_out`. These are the 400 codes specific to the Claude API's beta Update Bundle Plugins method for Claude Tag.